**Update User Profile on Claude Platform on AWS**

On Claude Platform on AWS, the beta Update User Profile endpoint, which changes chosen details of a user profile, is served from the regional host `aws-external-anthropic.$AWS_REGION.api.aws`. The request is signed with SigV4 using an AWS access key ID and secret access key. It also sends the headers `x-amz-security-token`, `anthropic-workspace-id` and `anthropic-version: 2026-10-21`.

```bash
curl https://aws-external-anthropic.$AWS_REGION.api.aws/v1/user_profiles/$USER_PROFILE_ID \
    -H 'Content-Type: application/json' \
    -H 'anthropic-version: 2026-10-21' \
    --aws-sigv4 "aws:amz:$AWS_REGION:aws-external-anthropic" \
    --user "$AWS_ACCESS_KEY_ID:$AWS_SECRET_ACCESS_KEY" \
    -H "x-amz-security-token: $AWS_SESSION_TOKEN" \
    -H "anthropic-workspace-id: $ANTHROPIC_AWS_WORKSPACE_ID" \
    -d '{
          "external_user_details": {
            "account_status": "suspended"
          }
        }'
```